**Q: My colleague wants to leave `34.162.142.92/32` and its neighbors in our allowlist as a fallback, in case Anthropic's requests still arrive from them. Sensible?**

No. Anthropic has phased out five outbound addresses, meaning addresses that it once used to connect to customers' systems. It no longer uses them, so delete any of these that you find in firewall rules or IP allowlists:

```text
34.162.46.92/32
34.162.102.82/32
34.162.136.91/32
34.162.142.92/32
34.162.183.95/32
```

The fixed outbound IPv4 ranges that Anthropic lists now are these two:

```text
160.79.104.0/21
153.61.208.0/20
```

You need the current ranges only if a firewall or allowlist restricts connections from Anthropic services such as MCP connectors. Every Anthropic customer shares them, so pair them with other access control.